A stay with no dates cannot be searched, so the shopping agent in Anthropic's commerce-agents repository is told to ask for that one missing fact before doing anything else, and to ask nothing more. A missing budget, size or recipient is treated differently: the search can still run, so the agent runs it and raises the open point in its reply text. This rule of searching by default and asking first only when the search is blocked is set by the `search-discovery` skill.